**File redirection (`< body.json`) for generated bodies**

Redirecting a file, as in `< body.json`, is the way to hand the `ant` CLI a Claude API request body that another command produced. Save that command's JSON or YAML output to a file first, then redirect the file into `ant`:

```bash
ant beta:agents create < body.json
```

Do not pipe the output directly. A piped document can arrive too late, in which case the CLI can send the request without it and give no warning.